**cURL and the `ant` CLI side by side for tag reports**

Both tools end up sending the same URL forms to the Usage and Cost Analytics API, whose project and project tag reporting is in beta (`analytics-usage-cost-2026-08-24`). They differ in who assembles the URL. The example tag has the key `department` and the value `R&D`.

| Goal | URL written for cURL | `ant` CLI |
| --- | --- | --- |
| Row per tag value | `group_by[]=tags.claude_project[department]` | `--group-by` with `tags.claude_project[department]` |
| One tag value | `tags[claude_project][department][]=R%26D` | `--tags`, nested as `{"claude_project": {"department": ["R&D"]}}` |
| No value for the tag | `tags[claude_project][department][]=` | an empty string as the value |
| Named projects | `claude_project_ids[]=claude_proj_...` | `--claude-project-id` with the IDs |

**Writing the URL yourself.** Grouping begins with `tags.` and filtering begins with `tags[`. Swap in your own key and value, but leave `claude_project` as it is. URL-encode values that contain spaces or special characters such as `+` or `&`, and encode any `+` or `=` in a key. Add `-g` so that cURL transmits the brackets as written.

**Letting the CLI write it.** Supply `R&D` unencoded. The CLI, like the SDK, encodes keys and values itself.

**What stays the same.** Several values under one key combine with OR, separate keys combine with AND, and more than 20 tag values in one request returns a `400` error. Either tool leaves a filter's key and value in the URL, where request logs can record them. Grouping by the tag, within the grouping limits, keeps the value out of the URL, though the key remains.